A developer inherits a command-line tool where one behavior can be set by a current name, a short alias, a negated form and an old deprecated name. He is unsure whether a review of setting interactions should count these as four settings or one.

The Claude Security plugin for Claude Code handles this in its Configuration Interaction Audit, stage 3 of the attack-surface-analysis skill, by normalizing options to internal state variables. Aliases, negated forms and deprecated names often map several user-facing options onto one internal flag. Interactions happen between internal variables, so the analysis works at that level, and reports map back to user-facing names.

For each option, Claude records six things: user-facing names, internal variable, type, default value, validation applied, and read sites.